**Only 20 environments come back from the Claude API. Can I raise that?**

You can. Twenty is the default value of `limit`, the optional query parameter on the beta List Environments endpoint (`GET /v1/environments`) that caps how many environments one response holds. It accepts numbers from 1 through 1000. This request asks for up to 1000:

```bash
curl "https://api.anthropic.com/v1/environments?limit=1000" \
    -H 'anthropic-version: 2026-10-21' \
    -H 'anthropic-beta: managed-agents-2026-04-01' \
    -H "Authorization: Bearer $ANTHROPIC_API_KEY"
```

Since 1000 is the ceiling, a longer list needs more than one request: pass the response's `next_page` token as the `page` parameter to fetch the rest.